On the Claude API, a beta header opens access to experimental features and new model capabilities that have not yet become part of the standard API. Cloud environments in Claude Managed Agents, the `type: cloud` configurations that define where an agent's sessions run, are a beta feature with a required header of this kind. Its value is:

```text
managed-agents-2026-04-01
```